**"More passes, same cost" as loop configuration**

A team wants its Claude-powered app to pass more eval cases but will not accept a change in cost. During `/claude-api hillclimb`, the state file `_state.json` expresses that wish by reusing ids declared elsewhere in the file:

```json
"metrics": [{"id": "pass", "kind": "binary", "label": "Pass"}],
"perf_fields": [{"id": "cost_usd", "label": "Cost", "unit": "$"}],
"goal": {"target": "pass", "direction": "higher", "hold": ["cost_usd"]}
```

The score to raise matches the `metrics` id `pass`, while the value to keep steady matches the `perf_fields` id `cost_usd`. The key tying them together, and guiding the choice of best round, is `goal`.